The GitLab plugin for Claude Code lets a user work with GitLab projects in natural language once it has been installed and authenticated with a GitLab account. Its marketplace listing suggests four prompts to try: "show me open merge requests in my project," "what's the status of the latest pipeline," "create an issue for the authentication bug," and "list recent commits on the main branch."